**What's the Go syntax for switching Claude's thinking off explicitly?**

In the Anthropic Go SDK, set the `Thinking` field of `anthropic.MessageNewParams` to a `ThinkingConfigParamUnion` whose `OfDisabled` variant points at an empty `ThinkingConfigDisabledParam`:

```go
Thinking: anthropic.ThinkingConfigParamUnion{
    OfDisabled: &anthropic.ThinkingConfigDisabledParam{},
},
```

This turns off Claude's internal reasoning only on a model that allows it, so check which one you're calling. Claude Opus 5 accepts the setting at effort `high` or lower, and returns a 400 when it's paired with `xhigh` or `max`. Claude Opus 5.6, Claude Sonnet 5.6 and Claude Opus 5.5 reject it with a 400 at every effort level. For those three, lower `Effort` under `OutputConfig` instead.